A student who trains for programming contests wonders whether AI will someday do what she practices every weekend, and whether any top competitor has asked the same thing. Scott Wu did. He was world champion of competitive programming at 17, and according to Anthropic's Problem Solvers page he wondered for years whether AI would do what he could.

Wu is now co-founder and CEO of Cognition, which the page describes as the team behind the first AI software engineer. That "first" is the page's characterization of the company. Cognition is one of six companies featured on the page, which presents unscripted conversations between founders building on Claude and the Anthropic engineers embedded in their work.